# Questions and answers about Canva Design Skills - Automations.app

**Who makes the plugin, and where is it listed?**
Automations.app makes it, and it appears among the plugins in the Claude marketplace under the name Canva Design Skills - Automations.app.

**How many workflows does it provide?**
There are twelve Canva design workflows, each independent of the others. Briefs, brand kits, social assets, ads, presentations, templates, accessibility and export are the areas they address. The individual workflows are named skills, such as `canva-ad-creative` and `canva-accessible-layout`.

**What does "Verified" mean on its listing?**
Verified is the plugin's developer tier. It indicates that Anthropic has verified the identity of the developer the plugin comes from.

**Which skill handles advertising work?**
That is `canva-ad-creative`. It produces two kinds of design in Canva: ad concepts that can be tested, and placement-specific versions, which are versions made for particular ad placements.

**Does the ad skill launch ads?**
No. The marketplace listing says `canva-ad-creative` designs its concepts and versions "without launching ads."

**Which skill handles accessibility?**
`canva-accessible-layout` does, by auditing a Canva layout. Readable text is one thing it checks, and contrast, structure and alternatives are the other three.

**How do those two skills differ?**
One creates and the other inspects. `canva-ad-creative` designs ad concepts and versions, whereas `canva-accessible-layout` audits a layout.